**My first Claude Managed Agents request is ready, with `agent_toolset_20260401` enabled. Do I need to opt in to anything before sending it?**

Yes. Send the beta header value `managed-agents-2026-04-01` with the request. It is required for the agent toolset, the bundle of built-in tools (`bash`, `read`, `write`, `edit`, `glob`, `grep`, `web_fetch` and `web_search`) that Claude can use on its own during a session. A beta header is how you opt in to a feature before it joins the standard API.

Switching models won't remove the requirement. The toolset has beta status on every model, so an agent on `claude-opus-5-6` and an agent on `claude-haiku-4-5-20251001` both need the same header.